Following instructions and answering questions well do not come automatically from learning to predict the next word. A model at that stage, called a pretrained model, often yields the desired behavior only to someone highly skilled at prompt engineering. Two techniques make it useful across many more tasks: fine-tuning, which is further training on additional data, and reinforcement learning from human feedback (RLHF). Both were applied to the model behind Claude.